A Zoom app that changes phone data for every user, for example by assigning a number to someone, changing a calling plan or profile settings, updating many users' properties in one batch, posting an SMS message, uploading a fax file or deleting a user's call history, will find those APIs listed under one classic OAuth scope. In the scopes reference that ships with the Zoom plugin's oauth skill in anthropics/knowledge-work-plugins, that scope is `phone:write:admin`, defined as viewing and managing all users' phone information.